Early evidence that planning before coding works comes from two numbers: what fraction of changes merge on their first implementation pass, and how long it takes to get from an approved plan to a merged pull request. Later evidence comes from counting rework cycles for each change in PR metadata and from checking how frequently the merged diff agrees with plan.md, the committed implementation plan. Anthropic assigns the first pair as leading indicators and the second as lagging indicators for Claude Code plan mode in "The AI-native SDLC playbook."